# Vocabulary for streaming tool use in the Claude API TypeScript SDK

**Tool runner.** The object returned by `client.beta.messages.toolRunner`, in the beta namespace of `@anthropic-ai/sdk`. It sends the conversation to Claude, executes the tools Claude calls and continues turn by turn. A runner is single-use: once consumed, it cannot be iterated again.

**`runner.params`.** The runner's request parameters, including the conversation so far. Declare the runner with `let`, and a failed turn can be re-issued with `runner = client.beta.messages.toolRunner({ ...runner.params })`. Finished tool calls are not repeated, and the failed turn, which was never appended, is requested again.

**Message stream.** What each pass of `for await (const messageStream of runner)` yields when the runner was created with `stream: true`. One stream covers one turn. Iterate it for events, then call `await messageStream.finalMessage()` to get the whole message.

**`betaZodTool`.** A helper imported from `@anthropic-ai/sdk/helpers/beta/zod` and paired with `z` from `zod`. Its `inputSchema` is a Zod object, and its async `run` function takes the validated input and returns the tool result. The tool belongs in the runner's `tools` array.

**Eager input streaming.** A per-tool setting, `eager_input_streaming: true`. When it is absent, the API buffers every tool-input parameter and delivers `input_json_delta` in one burst at the end. SDK 0.136.0 and later accept it among the `betaZodTool` options. Earlier releases need it spread onto the returned tool:

```typescript
// 0.136.0 and later
betaZodTool({ name, description, inputSchema, run, eager_input_streaming: true });
// before 0.136.0
({ ...betaZodTool({ name, description, inputSchema, run }), eager_input_streaming: true });
```

**`hasToolUse`.** An application variable, not an SDK field, that records whether a finished turn contains a tool call: `message.content.some((b) => b.type === "tool_use")`. Read together with `message.stop_reason`, it tells the application whether the runner may safely execute that turn's tools.